**Q: Attachment limits for the Claude sidebar in Google Docs?**

Claude for Google Workspace, the beta sidebar for Google Docs, Sheets, and Slides, lets you attach reference files and images that Claude reads alongside the file you have open. Three limits apply:

- Up to 20 files per message
- 30 MB per document
- 10 MB per image

So a 25 MB document fits, while a 12 MB image is over the limit. Attaching is the way to give Claude material that lives outside the open file, such as a style guide that you want a draft to follow. You can also paste the content straight into the chat.